**Two Claude Tag errors that always need a mention**

Halfway through a product launch plan, Claude's reply in Slack breaks off. Dev, a marketing manager, expects it to try again unprompted, as it did after an error last week. The message he sees in the thread is one of two that work differently.

In Claude Tag, the Claude app for Slack channels and DMs, these messages always ask for a mention and never promise an automatic retry:

> The API request timed out and I stopped after retrying. Mention me to continue.

> An API server error cut my last response short, so it may be incomplete. Mention me to continue.

When either one appears, Dev should mention `@Claude` in the same thread. The second message also warns that the last response may be incomplete, so he shouldn't treat the cut-off plan as finished.